Sofia, a cancer biology PhD student, wrote her own rules about which materials she will give an AI. Now she has a list of five experiments to try with Claude and has not checked whether any of them would need something those rules keep back.

The Claude Academy course AI Fluency for Scientists (beta) folds that check into the request that creates the "experiments" file, the table of experiments, hypotheses and results. With her "sharing rules" file already in the folder, Sofia adds this line to the same prompt:

```
Tell me if any experiment needs material that my sharing rules say not to share, and suggest an openly available substitute.
```

Claude is asked both to flag the conflict and to propose openly available material in its place, so she can still run the experiment within her rules.